**Getting a store's directory without guessing**

A script needs to recognize which of an agent's file operations touched its memory store, so it needs the store's sandbox directory. Deriving that directory from the display name is the wrong approach. Claude Managed Agents, where memory stores are a beta feature for cross-session text, already reports the exact location on the session's memory-store resource. Look for `mount_path`; a Go or C# program reads `MountPath`, and a Java or PHP program reads `mountPath`. Amazon Bedrock is an exception to directory mounting, since agents there use service-run memory tools to get at a store.